# Decision guide: container, virtual machine, or cloud session for Claude Code

These four options move Claude Code's work into a container or a virtual machine (VM). Find the situation that matches yours.

**Your team works in VS Code or a compatible editor and has Docker.** Consider a dev container. The editor manages a Docker container that has your project mounted and Claude Code running inside, and you describe it in a `.devcontainer/` directory in the repository. Setup effort is medium.

**Your organization already runs containers or CI runners.** A custom container is the most common path here. Any Docker or OCI image will do, and you supply the network policies, mounted volumes, and seccomp profiles. Setup effort is medium to high.

**Your security policy requires kernel-level separation between the agent and the host, or no host-level approach meets your compliance requirements.** Use a dedicated VM. It gives the strongest separation, because it has its own kernel and, when deployed in the cloud or as a microVM, its own virtualized hardware. Cloud instances, local hypervisors, and microVMs such as Firecracker all qualify. Setup effort is high.

**You want commands to run in a VM but do not want to provision infrastructure, or you delegate tasks from a device with no local development environment.** Use a Claude Code cloud session, which by default runs shell commands and file edits in a VM hosted by Anthropic. It needs a Claude subscription.

None of these choices alters what reaches the model. Prompts and the files Claude reads go to the Anthropic API or your configured provider with or without a sandbox.